Cutting the cost per run to $1.40 did not make round 2 the leader in the sample eval hill-climb of a Claude app. That round's change, `effort=medium`, reached 0.68 on test (0.71 on train), short of the 0.70 test score (0.73 train) that round 1's when-to-search rule earned at $2.97 per run. Neither recency nor low cost settles the ranking in `/claude-api hillclimb`; the test score decides which round is named best, and here that is round 1.